**Questions and answers on how a product-legal launch review ends**

These answers describe the launch-review skill in the product-legal plugin of Anthropic's claude-for-legal repository. The skill has Claude review a planned launch against a legal team's framework, and it is invoked with a command such as:

```
/product-legal:launch-review PROJ-1234
```

**Does a finished review mean the launch is approved?**
No. Among the things the skill says it does not do is approve the launch. Its wording is: "It doesn't approve the launch. It informs the approval."

**What happens to marketing claims?**
That depends on how much marketing the launch involves. Where the marketing component is substantial, Claude is told to hand the claims section to another skill, marketing-claims-review.

**What comes last in the output?**
Claude ends with a next-steps decision tree, a list of options for what to do after the review. The lawyer chooses among them.

**Which options does the tree contain?**
By default there are five branches: draft the X, escalate, get more facts, watch and wait, and something else.

**Must every review show exactly those five?**
It need not. The skill treats the defaults as a place to begin and says they are not a lock-in. Claude is instructed to tailor the options to whatever the review just produced.